Forty-eight hours is the outer limit of the window for publishing an earnings update on time: the target is 24-48 hours from the company's earnings release. A report that misses this window and appears more than 48 hours afterward is to be acknowledged with the words "delayed reaction". Both rules come from the timeliness checklist in the best-practices reference of the earnings-analysis skill, which ships in the earnings-reviewer plugin of Anthropic's anthropics/financial-services repository.